**Q: I spent a day checking my mouse handlers, and they seem fine, yet picking an item from a select list still fails. What else can I try?**

Try a prompt change. With the computer use tool, some UI elements can be tricky for Claude models such as Claude Opus 5.5 to manipulate through mouse movements, and dropdowns and scrollbars are typical examples. The recommended workaround is to tell the model to use keyboard shortcuts.

An instruction could read: "Use keyboard shortcuts instead of the mouse for dropdowns and scrollbars."

In `computer_toolset_20260801`, those presses reach your application through the `key` member, whose `text` names a key or combination such as `"Tab"` or `"Return"`.